**A 24-hour gap between batch creation and expiry**

Exactly 24 hours separated the creation time and the expiry time of the sample batch in the Claude Cookbook's Message Batches API tutorial, published October 8, 2024 and written with the Anthropic Python SDK. That batch was created at 00:46:30.694748 UTC on October 8, 2024, and its expiry was set to the same time on October 9, 2024. The expiry value stayed unchanged while the batch went from `in_progress` to `ended`. On the batch object, creation is recorded in `created_at` and expiry in `expires_at`.